Claude Platform on AWS has progress updates in beta for seven models: Claude Fable 5.2, Fable 5.1, Fable 5, Opus 5.6, Opus 5.5, Sonnet 5.6 and Sonnet 5.5. No Mythos model is included. Microsoft Foundry (hosted on Azure) has the beta for three: Claude Opus 5.5, Sonnet 5.6 and Sonnet 5.5. Progress updates are the short notes that Claude writes between tool calls on the Messages API.